A game analytics team on Amazon EKS has several long agent sessions in progress, each building a player retention report. An operator wants to switch the sandboxes to ordinary containers this afternoon and asks whether timing matters.

It does. On an existing Amazon EKS install of self-hosted Claude Managed Agents, the step that moves sandboxes to `runc`, the standard container runtime, removes the `gvisor` class. That class is the Kubernetes RuntimeClass for gVisor, the sandboxed runtime that the team's current sessions use. The step in question is the chart upgrade, run after `cma-values.yaml` sets `runtimeClass` to `name: runc` and `create: false`:

```bash
helm upgrade cma kubernetes/chart --namespace cma -f cma-values.yaml --wait
```

The operator should hold this command until the team is finished with the sessions that use the `gvisor` class. Here that means waiting until the retention reports are done.